Appending `--transform id --raw-output` to a list command of `ant`, the command-line tool for the Claude API, strips each listed resource down to its bare ID and prints one ID on each line. `--transform id` selects the field, and `--raw-output` leaves off the quotes. Because the CLI is designed to compose with standard shell tooling, programs such as `head` and `xargs` can read these lines without further cleanup. This pipeline keeps the first three Claude Managed Agents agent IDs:

```bash
ant beta:agents list --transform id --raw-output | head -3
```